**`claude` exit status 126 after an npm 12 install**

`claude` exits with status 126 when npm has skipped Claude Code's install script in an npm 12 install. This came with Claude Code 2.1.346, released December 11, 2026, as an improvement to npm 12 installs. The error shown in that case was improved too: it gives the command that fixes the problem.